**Decision tree: which policy for an agent-related principal on Claude Platform on AWS?**

Answer these in order for each IAM principal that touches Claude Managed Agents, the feature set covering agents, sessions, environments, vaults, memory stores and webhooks.

**1. Is the principal a self-hosted sandbox worker?**
If so, attach `AnthropicSelfHostedEnvironmentAccess` to the identity the worker authenticates as and stop here. No narrower AWS managed policy is sufficient. It has no read wildcards, just six named actions: `ProcessEnvironmentWork`, `GetEnvironment`, `GetSession`, `UpdateSession`, `GetSkill` and `CallWithBearerToken`.

**2. Does it call models and merely look at agent resources?**
`AnthropicInferenceAccess` may be enough. Rule it out if the principal must create, update, archive, delete, process or rotate anything in Claude Managed Agents. The policy also lacks file creation and deletion, workspace mutation, and management of skills, user profiles, encryption keys and telemetry destinations.

**3. Does it call models and also change agent resources?**
Choose `AnthropicLimitedAccess`. It holds all of the inference policy's actions plus every action for agents, sessions, environments, vaults, memory stores, webhooks and self-hosted environment work. Be aware that the broad `Get*` and `List*` wildcards come with it.

**4. Will a person use this principal to open the Claude Console?**
The required action is `aws-external-anthropic:AssumeConsole`. There are three ways to get it:

- `AnthropicFullAccess`, by way of `aws-external-anthropic:*`.
- `AnthropicLimitedAccess`, where it is allowed only under a condition described in the AWS Managed Policy Reference.
- A custom policy that grants the action directly.